Mei manages onboarding messaging for a language-learning service, and her team builds that work as canvases in Braze. Before a quarterly review she wants both a quick overview of results and the more detailed numbers behind it, and she wonders whether Claude can fetch them.

Canvases are one of the 16 tool categories in the Braze connector for Claude. The connector's marketplace listing shows four canvas tools:

```
get_canvas_list
get_canvas_details
get_canvas_data_series
get_canvas_data_summary
```

Two of them concern the canvases themselves, as a list and as details. The other two concern data, and they match Mei's two wishes: `get_canvas_data_summary` for a summary and `get_canvas_data_series` for a series. No listed tool creates or edits a canvas, because the connector's write support is limited to content blocks, email templates, and media library asset uploads.